Grant-rfp-writer, a skill in Anthropic's small-business plugin, tells Claude to look for hard disqualifiers, meaning mandatory requirements the organization does not meet, before any drafting begins. Its made-up example concerns an HVAC solicitation whose Section L sets a mandatory past performance requirement. The good response reads:

```
NO-BID — mandatory past performance requires 3 federal contracts over USD 500k
in 5 years. You have 1 (USD 310k, 2024). Hard disqualifier in Section L.
Recompetes in 2029; two more qualifying contracts makes it a real target.
```

The reply states the requirement, the organization's shortfall, and what would make the later recompete worth pursuing.